**Q: My Claude API agent runs in the background and writes little notes like "now I'll check the next file" between tool calls. No human ever sees them. Surely telling it to stay quiet is a free speedup?**

It's a good candidate to test, but it isn't guaranteed to be free. When nobody reads the text between tool calls, an instruction not to write it removes output tokens, and fewer tokens means less time to finish. The risk is quality: that commentary can help keep the model on track during long tasks. Run the agent with and without the instruction on your eval, include long tasks in the comparison, and look at both seconds and scores before deciding.